**Q: I'm working through the test-driven development example in the appendix of Anthropic's guide "Scaling agentic coding across your organization." In Step 2 the tests run before any code is written. They're meant to fail there, correct?**

Yes. Step 2 of that example, in Chapter 08 of the guide, runs the authentication test file that Claude Code produced in Step 1:

```
pytest tests/test_auth_system.py -v
```

The expected output is that all tests fail with an ImportError or similar, because the implementation doesn't exist yet. The test file imports `AuthSystem`, `User`, `AuthenticationError` and `ValidationError` from a module named `auth_system`, and that module is only generated in Step 3.